Agent Approval Check, a GitHub Action in anthropics/claude-code-action, re-evaluates a pull request on every new push or comment. Because a push moves the head SHA, earlier `/approve <old-sha>` comments are flagged as stale. Native GitHub approving reviews behave differently: they still count toward the approval threshold, but submitting one does not trigger a run by itself. The action picks such a review up the next time the workflow runs, which is on a push or an `/approve` comment.